Some applications on Claude Platform need only one user profile for Enterprise Frontier Safeguards (EFS). To find out whether yours qualifies, check who holds the key and bucket and how you respond to the question about your end users. Holding the key and bucket yourself, combined with a No answer, puts you on the whole-application path, where a single user profile covers everything in your application for EFS.